MCP tunnels on Claude Platform connect Anthropic's back end to MCP servers that run inside a private network. The link is an outbound-only connection: a connector inside your network dials out, and MCP requests are then carried back over that open connection. No inbound port has to be opened on your side. MCP tunnels on Claude Platform are in research preview, and trying them requires requesting access at https://claude.com/form/mcp-tunnels.